**`thinking: {"type": "disabled"}` on Claude Opus 5**

`thinking: {"type": "disabled"}` switches off thinking, which Claude Opus 5 had on by default when it launched on July 24, 2026. Claude Opus 5 accepts the setting only at effort `high` or below, meaning `low`, `medium` or `high`.

```
thinking: {"type": "disabled"}
```

Paired with effort `xhigh` or `max`, the same setting returns a 400 error on Claude Opus 5. The release flagged this as a breaking change from Claude Opus 4.8.